The sample scheduled-scan workflow of the Claude Security plugin for Claude Code has two steps: a checkout that should be kept as it is, then the action with an API key and `model: opus`. Three optional inputs appear as comments: `scan_effort` (`low`, `medium` by default, or `high`), `scheduled_fail_on: never` to not fail on findings, and `allowed_bots: github-merge-queue[bot]`.

```yaml
    steps:
      - uses: actions/checkout@v5
        with:
          fetch-depth: 0
          persist-credentials: false

      - uses: anthropics/claude-plugins-official/plugins/claude-security
        with:
          anthropic_api_key: ${{ secrets.ANTHROPIC_API_KEY }}
          model: opus
```